**`APIError.type` and `stop_details` in the Anthropic TypeScript SDK**

`APIError` in the Anthropic TypeScript SDK gained a `.type` field in version 0.81.0, released on 2026-03-31. The field's purpose is to identify the kind of error. The next release, version 0.82.0 on 2026-04-01, added structured `stop_details` to message responses. The two additions live in different places: `.type` is on the error object, and `stop_details` is on the message response.